**Which Claude Code commands a no-feedback policy blocks**

An organization policy that disallows product feedback from Claude Code affects three commands, so switching from one to another won't get around it. Each one answers that it "is disabled by your organization's policy", with the name of the command you entered at the start. The reply may continue with a pointer to the public GitHub issue tracker, or it may stop after that one sentence. The three commands are `/feedback`, `/bug` and `/share`.